An Update Bundle body in the Claude Tag API (beta, Claude Enterprise organizations only) treats a missing `instructions` field differently from an empty one. With the field left out, the Bundle's instructions stay as they are. With `null` or an empty string, they are cleared. The empty string is the dependable choice for clearing, because some clients drop a `null` field from the request, and the API then sees no field at all.